**Tool-use and tool-result event pairs in Managed Agents**

`agent.tool_use` and `agent.tool_result` form one pair of Claude Managed Agents events: the first says the agent used a built-in tool from `agent_toolset_20260401`, and the second delivers that tool's result. `agent.mcp_tool_use` and `agent.mcp_tool_result` form the matching pair for MCP tools. Both of the `_use` events carry an `evaluated_permission` field whose value is `allow`, `ask` or `deny`. They usually carry an `evaluation` field too, but not always, so a parser should treat `evaluation` as optional.